**Once my Electron app has left the Zoom meeting, I figure we're done and there's nothing else worth doing. Is a separate cleanup step really needed?**

Leaving the meeting is not the end of the sequence that the Zoom plugin for Claude recommends for Electron Meeting SDK integrations. Its final step is to leave the meeting and also release SDK resources cleanly, and its sequence diagram lists cleanup as its own stage after `leaveMeeting`. The plugin gives a specific reason: "Cleanup prevents stale state and callback leaks on app relaunch." The app subscribes callbacks after joining or starting a meeting, and according to the plugin, cleanup is what keeps callbacks from leaking and old state from lingering when the app is relaunched.